Before pushing changes to Anthropic's Claude for Legal repository, contributors are asked to validate the managed-agent cookbooks, the directories that support headless deployment of agents. Validation means a dry run of every one of those cookbooks plus a lint of orchestrator tool scope. A single shell command covers both checks:

```
bash scripts/test-cookbooks.sh
```